**`messages.create()` with a raw schema, start to finish (Python)**

`messages.create()` in Anthropic's Python SDK takes a raw JSON schema through `output_config`, which requests structured outputs: a response from Claude that follows the schema. The JSON arrives in a text block, and `json.loads()` converts it to a dict. Here `schema` is a JSON schema dict and `email_text` is the email to process.

```python
import json
import anthropic

response = anthropic.Anthropic().messages.create(
    model="claude-opus-5-6",
    max_tokens=1024,
    messages=[{"role": "user", "content": "Extract the key information from this email: " + email_text}],
    output_config={"format": {"type": "json_schema", "schema": schema}},
)
contact = json.loads(next(block.text for block in response.content if block.type == "text"))
```